It is a busy sales afternoon, and Dmitri, the site search manager at an electronics store, wants to change the order in which products appear in search results. A colleague in marketing told him that her campaigns made through Claude always land in Bloomreach as drafts, so he assumes that he can experiment safely.

That assumption is wrong for search. Loomi Connect, the Claude marketplace plugin for Bloomreach Marketing and Search accounts, has write tools that create or update Search ranking rules and A/B experiments. Its listing carries a warning: "Search merchandising writes change live search configuration immediately for site visitors."

His colleague's experience is accurate for her own work, since Marketing campaigns and scenarios are saved as drafts and don't go live until activated in the Bloomreach UI. Dmitri's merchandising change has no such waiting step, so shoppers on the site are affected as soon as it is written.